**A customer has three teams using our product. How many user profiles do I need for Linked billing?**

My instinct was one profile per team.

**Answer:** Count Claude organizations, not teams. In Linked billing, a beta feature on the Claude API, the organization that gets linked is whichever one your customer selects when approving your app. So ask the customer how their teams use Claude organizations, then map your user profiles (the records in your organization that stand for customers) to match:

- If the three teams share one Claude organization, use one profile for all of them.
- If each team has a Claude organization of its own, use one profile per organization, which makes three here.

One profile per team fits only the second arrangement.